`/design` and `/slides` brought designs and slide decks to local Code sessions in Claude Desktop v20.3155.1 (2026-12-24) for third-party (3P) deployments. They work where `artifactsEnabled` is on together with `artifactsDesignEnabled`, `artifactsSlidesEnabled`, or both. Claude asks before it saves a deck or design. Small changes to one that Claude saved in the same session don't need another approval.